**Three, three, three, two and one: models with SDK refusal retries**

Mythos contributes three models (`claude-mythos-5-2`, `claude-mythos-5-1`, `claude-mythos-5`), and Fable contributes three (`claude-fable-5-2`, `claude-fable-5-1`, `claude-fable-5`). Opus adds `claude-opus-5-6`, `claude-opus-5-5` and `claude-opus-5`. Sonnet has two, `claude-sonnet-5-6` and `claude-sonnet-5-5`, and Haiku has only `claude-haiku-5-5`. Together these twelve are the supported models for client-side refusal fallback, the beta middleware with which Claude SDKs retry refusals.